Evidence that an Anthropic employee has viewed your organization's prompts or responses comes in the form of audit events delivered through the Compliance API. The feature that produces them is called Access Transparency. Not every customer can have it, because availability depends on eligibility. Your contract terms address that question, and your Anthropic account representative can answer it too. Coverage also has limits: products such as the Message Batches API and the Claude consumer plans fall outside it.